The "API vs MCP Routing Matrix (Hard Stop)" is a table in `zoom-general`, a skill of the partner-built Zoom plugin in `anthropics/knowledge-work-plugins`. It chooses between Zoom's REST API and its MCP tooling for AI agents. The first row assigns deterministic backend automation, account/user configuration, reporting and scheduled jobs to `zoom-rest-api`, giving as the reason "Explicit request/response control and repeatable behavior". A guardrail below the table warns against replacing deterministic backend APIs with MCP-only routing.